**Decision guide: whether and how to use the clinical-trial-protocol skill's template**

These questions concern the clinical trial protocol template (FDA-Clinical-Protocol-Template.md) in the clinical-trial-protocol skill of Anthropic's anthropics/healthcare repository. IND stands for Investigational New Drug and IDE for Investigational Device Exemption, both applications to the Food and Drug Administration (FDA).

**Is the trial Phase 2 or 3, funded by the National Institutes of Health (NIH), and conducted under an IND or IDE application?** This is the case for which the template is a suggested format, and investigators of these trials are encouraged to use it.

**Is it a phase 2 or 3 IND/IDE trial developed by someone outside that NIH-funded group?** The template says that it may be useful to these other developers too.

**Does a completed protocol amount to a full IND or IDE submission?** It does not. The template warns that it is just one piece of the information required. Complete details for an IND are in 21 CFR Part 312: Investigational New Drug Application, and for an IDE in 21 CFR Part 812: Investigational Device Exemptions. CFR is the Code of Federal Regulations.

**Can a section be omitted when it does not apply to the trial?** The template asks that it be included anyway, with an indication that it is not applicable.

**Can the sections be rearranged?** The template calls it important to incorporate all of its sections and to keep them in the same order.